**I have a session ID and a long list of Docker volumes. What name pattern am I looking for?**

When self-hosted Claude Managed Agents runs on Docker Compose, the volume behind a session's `/workspace` is called:

```
<project>-ws-<session-id>
```

Look for your project name, then `-ws-`, then the session's ID. Once you have found it, mount it read-only to copy the files, and use a tool that doesn't follow symbolic links, such as `tar`. This pattern is specific to Compose. A Kubernetes deployment uses `workspace-<sandbox-name>` instead, so a script written for one platform won't match volumes on the other. A session with no `/workspace` volume has nothing to find here, since its files go with its sandbox.